**Why trusted DNS matters for a sandbox host list**

When a network rule permits a hostname, the DNS answer for that name decides which address gets allowed. In one egress mode of the `cma-sandboxes` Helm chart for Claude Managed Agents (beta), no set of blocked ranges checks that answer, although the default mode does keep such ranges. That is the reason to name only hosts with DNS you trust. DNS lookups themselves can also smuggle data out of the sandbox. The mode in question is `fqdnGke`, set through `egress.mode` on Google Kubernetes Engine (GKE) with Dataplane V2.